**I've been through the mail, alias and settings tools for Airmail's Claude plugin. What does it list for calendars, and is anything else left over?**

For calendars, the Airmail MCP server's tools include `list_calendars` and `list_events`. Both appear on the Airmail page in the Claude marketplace, which also says that the plugin lets Claude manage calendars and reminders through the Airmail email client for macOS. Three more tools on that page fall outside the mail, alias, settings and calendar groups: `manage_capabilities`, `start_convo` and `share_icloud`. The first two of those, `manage_capabilities` and `start_convo`, open the page's tool list, and the two calendar tools close it.